Tomás, a retired carpenter, typed "plan a trip to Lisbon" into Claude and wondered why the request said so little about the trip he had in mind. A good itinerary request to Claude carries more. It states the destination and the trip length, then names specific interests that go beyond generic categories: the particular experiences, neighborhoods or styles the traveler cares about. It also includes practical details that affect scheduling, such as travel pace, group size and budget.

Tomás can rewrite his message along these lines: five days in Lisbon in early June, two travelers on a modest budget, Manueline and Pombaline architecture at the actual monuments, neighborhood restaurants where locals eat, and 8-10 miles of walking daily instead of transit. Claude filters its research through criteria like these when it builds the daily plan.